A procurement manager at an online education company receives a request from the finance team for new accounting software that works with AI agents. His company has already committed to spend with Anthropic, and he wonders whether that commitment could help pay for the purchase. The software is Rillet, an agentic ERP (enterprise resource planning system) powered by Claude. Rillet is available through Claude Marketplace, and eligible customers can put a portion of their Anthropic commitment toward buying it. Two limits matter to him: the option depends on eligibility, and it involves a portion of the commitment. His next step is the one that Rillet's listing gives under "How to buy Rillet": "Contact our team to find the right path for your organization."